**How to handle a custom tool call in Claude Managed Agents**

Of the three tool kinds in Claude Managed Agents, custom tools are the ones your application executes itself. The other two kinds are the prebuilt Claude Agent tools (`agent_toolset_20260401`) and MCP tools (`mcp_toolset`). What separates the three is who runs the tool, and that decides how much code you write.

Suppose an inventory agent needs a stock count from a function in your backend, and you have made that function a custom tool. Each call goes through four steps.

1. **Receive the request.** The agent emits an `agent.custom_tool_use` event.
2. **Check the permission.** Read `evaluated_permission` on that event before doing any work.
3. **Run the tool if the call is allowed.** Your application performs the stock lookup. If the call is not allowed, do not run it.
4. **Return the outcome.** After running the tool, send a `user.custom_tool_result` event back.

Step 2 is easy to skip. A handler that executes the function as soon as `agent.custom_tool_use` arrives ignores the condition on which the call may proceed.

The prefixes help keep the two events straight: the request begins with `agent.` because the agent emits it, and the reply begins with `user.` and comes from your side.

Compare the case where the same stock lookup is a capability exposed by a connected MCP server. It is then an MCP tool, and Anthropic's orchestration layer runs it. Your part is to grant access through `mcp_toolset`, which is done per server. With two MCP servers connected, access to each is granted separately.